An email written by Claude can go out immediately, be scheduled for a later time or be passed to teammates for review. It may be a new message, a reply or a forward, and it may carry attachments or start from a saved template. Claude can draft only where write access is turned on, and it can send a draft only where send access is turned on. The Spark plugin supplies these composing features.